Extended thinking is a special case of Claude's general thinking feature, and it inherits that feature's mechanics. Thinking blocks, summaries, signatures and billing all work as they do for any thinking on Claude Platform. What sets it apart is the per-request token budget, `budget_tokens`, set in the Messages API on earlier models such as Claude Opus 4.5. The mode is deprecated, and Claude 4.7 and later models do not support it.